Step 4.5 of the board-minutes skill (corporate-legal plugin, Anthropic's claude-for-legal repository) is a consequential-action gate, a check made before minutes are adopted as final. Claude is to read `## Who's using this` in the plugin's CLAUDE.md. If the Role is Non-lawyer, it asks whether an attorney has reviewed the draft, explaining that adopted minutes are the official record of what the board decided and the primary evidence of authorization for actions taken at the meeting. Claude is not to produce the final adoption-ready version without an explicit yes. A marked-DRAFT for attorney review is fine.